**Q: I'm new to the Anthropic Go SDK. I have someone's user ID, so how do I look them up in my organization and then change their record?**

Use two methods of the beta service `client.Beta.Organization.Users`. `Get` needs only a context and the user ID, with no params struct, and sends GET /v1/organizations/users/{user_id}. `Update` sends POST to that same path and takes a third argument of type `anthropic.BetaOrganizationUserUpdateParams`, which carries the changes. Each call returns `(*anthropic.BetaOrganizationUser, error)`, so you handle both results the same way.

```go
user, err := client.Beta.Organization.Users.Get(ctx, userID)

// body is an anthropic.BetaOrganizationUserUpdateParams value
updated, err := client.Beta.Organization.Users.Update(ctx, userID, body)
```

Here `ctx` is a `context.Context` and `userID` is a string.